A bookkeeper who serves several small clients wants to see one of her everyday tools working with an AI assistant before she suggests it to anyone, and she can't travel to a class. Anthropic announced the Claude for Small Business partner webinar series for this kind of learning. It said that 14 technology partners would each host a free, live webinar on their connector, the link between their tool and Claude, from late September through November. Each session covers three things: what the connector can do inside Claude, how data moves between the tool and Claude, and a workflow that attendees run live before the session ends. By picking the webinar for a tool she already uses, the bookkeeper would finish the session having run a workflow herself.